**Q: How old a browser can my users have and still join through the Zoom Meeting SDK for Web?**

Zoom supports the current release of each browser and the two versions before it. That policy appears in the browser support reference of the Meeting SDK skill in the Zoom plugin, a partner-built Claude plugin for planning, building and debugging Zoom integrations, published in the anthropics/knowledge-work-plugins repository.

The window is three versions wide and moves with each release. If Chrome 140 is current, Chrome 138, 139 and 140 are supported. If Safari 18 is current, Safari 16, 17 and 18 are. The same rule gives Firefox 128 to 130 when Firefox 130 is current, and Edge 128 to 130 when Edge 130 is current.